**Q: I've seen two styles of TypeScript code for Claude on Amazon Bedrock's `bedrock-mantle` endpoint, one with a Bedrock-named class and one with plain `Anthropic`. How do I choose?**

Let your credentials decide. The standard `Anthropic` client, given a custom base URL, can reach `bedrock-mantle`, but a bearer token is the only authentication it supports there. If your requests must be signed with SigV4, AWS's request-signing scheme, the SDK requires the dedicated Bedrock Mantle client. That class is `AnthropicBedrockMantle` in both TypeScript and Python. In TypeScript it comes from the `@anthropic-ai/bedrock-sdk` package:

```typescript
import { AnthropicBedrockMantle } from "@anthropic-ai/bedrock-sdk";

const client = new AnthropicBedrockMantle({
  awsRegion: "us-east-1"
});
```

So there are two routes: the Mantle client, which SigV4 requires, and the standard client, which is limited to bearer tokens.